**So my Claude Code plugin loads fine, but none of its hooks ever fire. I did hand-edit the hooks file yesterday. Could that be it?**

Quite possibly. If `hooks/hooks.json` isn't valid JSON, a Claude Code session still loads the plugin but leaves out the hooks defined in that file, and it keeps doing so until the file is fixed.

Run the validator against the plugin root:

```shell
claude plugin validate <path>
```

Broken JSON is reported as `Invalid JSON syntax: <parse error>`. The same message appears when the manifest itself is malformed, so the culprit can be either the manifest or `hooks/hooks.json`. Repair the JSON and rerun the command until it reports no errors.